An organization whose AI pilots have succeeded needs three things to reach enterprise-wide transformation, according to Anthropic. Training programs have to be structured, centers of excellence (specialized teams for sustaining and expanding AI capabilities) have to be dedicated to the work, and governance has to scale as adoption grows. Anthropic sets out these requirements in Chapter 04 of its Enterprise AI Transformation Guide, the step numbered 3 and titled "Scale impact."